The weekly report at a restaurant review aggregator lists only 20 message batch IDs, although the team knows it has submitted more batches to the Claude API than that. The Ruby script loops over the first response and stops.

List methods in the Claude API are paginated: results come back a page at a time. The Anthropic Ruby SDK attaches an auto-paginating iterator, `auto_paging_each`, to each list response. It requests further pages as they are needed, so the script needs no code of its own for fetching page two, page three and onward.

```ruby
anthropic = Anthropic::Client.new
page = anthropic.messages.batches.list(limit: 20)

page.auto_paging_each do |batch|
  puts(batch.id)
end
```

The block runs for each batch in turn and continues past the first page. For code that must act between pages, the same response offers `#next_page?` and `#next_page`.